Several agents at an event-ticketing company draft venue FAQs, and each asks Claude Sonnet 5.5 for direction when it gets stuck. One agent is due to move to Claude Sonnet 5.6, and the developer needs to know whether the shared setup survives.

These agents use the advisor tool (beta header `advisor-tool-2026-03-01`), in which an executor model consults an advisor model mid-generation. As an advisor, Claude Sonnet 5.5 (`claude-sonnet-5-5`) serves eight executors: Sonnet 5.5, Sonnet 5, Sonnet 4.6, Opus 4.8, Opus 4.7, Opus 4.6, Haiku 5.5 and Haiku 4.5. Claude Sonnet 5.6 is not among them, and that pair returns a `400 invalid_request_error`.

The upgraded agent needs a different advisor, for example in Python:

```python
tools = [
    {
        "type": "advisor_20260301",
        "name": "advisor",
        "model": "claude-sonnet-5-6",
    }
]
```